**Reading a settings file after changing the Claude Code update channel**

Claude Code records release-channel choices in `autoUpdatesChannel`, and several actions edit settings on your behalf. These diagnostic notes explain what you may find.

**`"autoUpdatesChannel": "stable"` appeared in `~/.claude/settings.json`.** That file holds user settings, and Claude Code writes the value there when stable is chosen under **Auto-update channel** in `/config`. Running `claude install stable` or `claude install latest` also saves the channel named in the command.

**The key disappeared.** Switching back to latest in `/config` removes it. An unset key means Claude Code follows `"latest"`.

**A `minimumVersion` key showed up.** Moving from `"latest"` to `"stable"` in `/config` raises a prompt that offers to allow a downgrade or stay on the current version. Choosing to stay sets `minimumVersion`, which stops background auto-updates and `claude update` from installing anything older. The file then resembles this:

```json
{
  "autoUpdatesChannel": "stable",
  "minimumVersion": "2.1.323"
}
```

**The channel value changes nothing.** Find out how Claude Code was installed, because a Homebrew install ignores `autoUpdatesChannel`. The cask decides instead, with `claude-code` on stable and `claude-code@latest` on latest. On those installs `claude update` defers to `brew upgrade`.

**Updates keep arriving on stable.** Stable is still a channel that background auto-updates follow, typically about one week behind and skipping releases with major regressions. Turning auto-updates off entirely takes a different control, the `DISABLE_AUTOUPDATER` variable, which you set in the `env` settings key.